Aisha runs the outbound proxy at a small publishing company and allows requests by URL pattern. A developer's Rust app follows live activity from an agent. The feed for a whole job passes, but the feed for one strand of that job is blocked. Her rule only matches URLs ending in `/events/stream`.

The two paths are shaped differently. In the Anthropic Rust SDK, the beta call that streams one Managed Agents session thread is `client.beta().sessions().threads().events().stream(EventStreamParams)`, and it sends:

```
GET /v1/sessions/{session_id}/threads/{thread_id}/stream
```

Here `/stream` follows the thread ID directly, with no `events` segment, even though the Rust accessor is named `events()`. The session-level stream, `client.beta().sessions().events().stream(EventStreamParams)`, is the one at `GET /v1/sessions/{session_id}/events/stream`. Aisha adds a second pattern for the thread path.